**Message threads by platform**

Message threads keep a Claude conversation on the server for a short time, which shrinks requests and keeps time to first token lower and steadier as the conversation grows. Support covers four platforms, each at the same stage:

| Platform | Status |
| --- | --- |
| Claude API | Beta |
| Claude Platform on AWS | Beta |
| Claude Models on Google Cloud (Anthropic managed) | Beta |
| Microsoft Foundry | Beta |

The feature requires the beta header `message-threads-2026-08-12`.